**Ops told me that our Claude traffic goes to Amazon Bedrock's "mantle" endpoint. I've never heard of it. What do I instantiate in C#, and must I hand it a config?**

Instantiate `AnthropicBedrockMantleClient`. It ships in the `Anthropic.Bedrock` NuGet package, the Anthropic C# SDK's package for Amazon Bedrock, and it is the client for the `bedrock-mantle` endpoint.

A config object is optional. The client can take a `MantleAwsClientOptions` object, but you aren't required to pass one.

Check the class name when you autocomplete, since the same package also contains `AnthropicBedrockClient`. That second class is meant for a different endpoint, `bedrock-runtime`, and its `InvokeModel` API. Which client you use depends on the endpoint, and yours is `bedrock-mantle`.